An access token printed by gcloud is the credential for listing a skill's versions in the Anthropic managed offering on Google Cloud:

```bash
curl https://claude.googleapis.com/v1/projects/$ANTHROPIC_GOOGLE_CLOUD_PROJECT/locations/global/workspaces/$ANTHROPIC_GOOGLE_CLOUD_WORKSPACE_ID/invoke/v1/skills/$SKILL_ID/versions \
    -H 'anthropic-version: 2026-10-21' \
    -H "Authorization: Bearer $(gcloud auth application-default print-access-token)"
```

Three variables fill the path: `ANTHROPIC_GOOGLE_CLOUD_PROJECT` for the project, `ANTHROPIC_GOOGLE_CLOUD_WORKSPACE_ID` for the workspace and `SKILL_ID` for the skill. The operation being invoked is the Claude API's List Skill Versions, sent with version `2026-10-21`.